**Token storage advice in the Zoom plugin's authentication-flows guide**

The authentication-flows guide of the partner-built Zoom plugin for Claude sets out two things to do and two to avoid when storing Zoom OAuth tokens. Tokens should be encrypted at rest, and web apps should use httpOnly secure cookies. Putting tokens in localStorage is marked insecure, and logging them leaks credentials.

```javascript
// DO: Encrypt tokens at rest
const encrypted = encrypt(accessToken, process.env.ENCRYPTION_KEY);
await db.tokens.upsert({ userId, encrypted, expiresAt });

// DO: Use httpOnly secure cookies for web apps
res.cookie('zoom_session', sessionId, {
  httpOnly: true, secure: true, sameSite: 'strict', maxAge: 3600000
});
```